**Questions and answers about code map playgrounds**

These answers describe the code map template of the playground skill, found in the Playground plugin of Anthropic's claude-plugins-official repository. A code map is an interactive architecture diagram that produces a prompt to copy back into Claude.

*What does the user see?* One side is a controls panel with view presets, layer toggles, connection type filters and the user's comments, each deletable. Beside it is an SVG canvas of nodes and connections with zoom controls and a legend at the bottom left. Under the canvas are the prompt output and a Copy Prompt button.

*What sets code maps apart?* The template names click-to-comment as the key differentiator. Clicking a node brings up a modal with the component name, file path and a textarea. Saving adds the comment to the list and gives the node a colored border. The sidebar entry shows the component name, a preview and a delete button, and deleting updates the node's appearance and regenerates the prompt.

*What goes into the prompt?* It begins with system context, naming the project's architecture and the visible layers, and then lists feedback per component under the component name and file path. Nothing but the comments the user added is included as feedback. When less than the full system is shown, the prompt states which layers are visible.

*How much should be on the map at the start?* For a specific codebase, the template calls for 15-25 key components with real file paths, 20-40 connections drawn from actual imports or calls, logical layers (UI, API, Business Logic, Data, External) and presets such as "Full System", "Frontend Only", "Backend Only" and "Data Flow".